**`httpx.get` for images hosted at a URL**

`httpx.get(IMAGE_URL, follow_redirects=True)` is how the Claude Cookbook image tutorial (March 3, 2024) fetches a picture in Python when only its URL is available. The downloaded bytes, found in `image_response.content`, are base64-encoded and decoded to a UTF-8 string. That string is sent to the Claude API in the same base64 image block used for local files. `IMAGE_URL` below is the picture's web address.

```python
import base64
import httpx

image_response = httpx.get(IMAGE_URL, follow_redirects=True)
image_response.raise_for_status()
IMAGE_DATA = base64.b64encode(image_response.content).decode("utf-8")
```